**Why is `SendMessage` refusing my messages between Claude Code sessions?**

*Cross-session messages used to always look sent, even when some never arrived. Lately I get refusals. What changed?*

Two releases made `SendMessage`, the tool one Claude Code session uses to message another, reject undeliverable messages up front. Version 2.1.235 (August 18, 2026) started refusing any message too large for cross-session delivery; before that, such messages were dropped silently. Version 2.1.236 (August 19, 2026) added a check for bursts: once a rapid run of messages would exceed what the receiving session's inbox accepts, further messages to it are refused, where previously they were reported as sent while being dropped. A refusal now tells you the message did not go through.